**Exit code 127 from a status line script on macOS and Linux**

Exit code 127 from a status line script in Claude Desktop on third-party (3P) on macOS or Linux means that a command the script runs wasn't found. The code shows up in `main.log`, in a `sessionStatusLine` entry with the words `ended with exit code`. Like any code other than 0, it hides the status line, the line of organization text above the message box. The fix is to have the script call each tool by its full path.